**What should I actually say to get a finance dashboard from Claude? I never know how to start these things.**

Cover three things in your message to Claude. First, explain your business and which metrics you care about. Second, hand over your invoice data. Third, ask for a dashboard that will help you make better business decisions. A short version could read: "I'm a freelancer and I've attached this year's invoices. I want to know my total income, what I earned each month, and which clients pay me the most. Please build a spreadsheet dashboard that helps me make smarter decisions about my business." Naming the metrics matters because Claude chooses the spreadsheet's features to suit the situation you describe.